Rendering a kitchen remodel takes minutes, while listing countertop finishes takes an instant. An interior design startup's handler treats each Claude response as either all slow work or all fast work.

That split doesn't hold on the Claude Messages API. With parallel tool use, Claude calls several tools in one response, and some can be async: run in the background, answered with a running result first and a late result afterward. The handler should decide call by call, starting the render and answering the finishes lookup immediately.

One Python `tools` list declares both tools and the wait tool, whose calls the loop holds while work runs:

```python
tools = [
    {
        "name": "render_room",
        "description": "Render the remodel. A render takes minutes.",
        "input_schema": {"type": "object", "properties": {}},
    },
    {
        "name": "list_finishes",
        "description": "List the countertop finishes.",
        "input_schema": {"type": "object", "properties": {}},
    },
    {"type": "wait_20261101", "name": "wait", "max_wait_seconds": 600},
]
```

The 600-second limit is the application's choice. Async tools require a supporting model and direct API calls, because the SDK's tool runner lacks support.